`SDKPermissionDeniedMessage`, the TypeScript Agent SDK event for tool calls denied without an interactive prompt, reports different denials depending on how a run handles permission prompts. With a `canUseTool` callback and the default `permissionPrompts: 'host'`, prompts go to the callback, and the event covers the denials that Claude Code decides on its own without calling it. With an MCP prompt tool set in `permissionPromptToolName`, the event by default doesn't report denied tool calls. Denials decided on the `PreToolUse` hook path are skipped in both setups.